**Optional headers of List Environments**

`anthropic-version`, `anthropic-beta` and `anthropic-workspace-id` are the three headers accepted by List Environments (`GET /v1/environments`), a beta method of the Claude API. All three are optional. `anthropic-version` and `anthropic-workspace-id` are strings, while `anthropic-beta` is an array of `AnthropicBeta` values. The documented example requests fill them in this way, with the workspace header appearing only in the Claude Platform on AWS example:

```bash
-H 'anthropic-version: 2026-10-21'
-H 'anthropic-beta: managed-agents-2026-04-01'
-H "anthropic-workspace-id: $ANTHROPIC_AWS_WORKSPACE_ID"
```